**Q: I've inherited a report from a measured Claude API latency search and the vocabulary is losing me. Could someone give me a glossary?**

Four terms cover most of it.

- **Configuration:** one pairing of model, effort level and thinking setting (model x effort x thinking).
- **Combination:** a set of changes switched on together, tried on the best configurations.
- **Pass:** a set of configurations run interleaved over the same tasks. You may also see it called a "run".
- **Full pass:** a pass over the whole eval, less any tasks that were set aside.

The first two look alike but refer to different things, and "full" does not promise every task in the eval if some were set aside. The baseline, which is the current setup, appears in every pass.